A developer of a strategy-game coach is estimating how quickly long sessions on Claude Opus 5.6 will fill the context. She has configured nothing about earlier reasoning and assumes it drops out after each turn.

On that model it stays. The Claude API's default applies whenever a request doesn't include `clear_thinking_20251015`, the context editing strategy that manages `thinking` blocks from earlier assistant turns. With the strategy absent, all prior thinking is kept on these models:

- Claude Opus 4.5 and later
- Claude Sonnet 4.6 and later
- Claude Haiku 5.5 and later
- all Fable and Mythos models

Her estimate should therefore include the thinking from previous turns. If she would rather save context space, she can override the default by including `clear_thinking_20251015` and setting its `keep` parameter. Context editing is in beta and needs the header `context-management-2025-06-27`.